Cleaning up your own records after a memory store disappears in Claude Managed Agents (beta) can't wait for one webhook per memory, because memories and memory versions never emit webhook events. That holds even when they are removed in the cascade from deleting their store. Fetching the store afterward isn't an option either, as there is no object left. One event covers the whole deletion, whether the store was active or already archived, and it should be taken as final: `memory_store.deleted`.